A link request in MCP elicitation asks the person using Claude to open a URL in their browser during a tool call. In a Claude chat conversation on specification version 2026-07-28, a remote MCP server should keep the link to 8 KiB in length. Claude refuses a link that is longer. When a link is refused in chat, the person can decline the request but can't continue.